`userPluginMarketplacesEnabled`, the Claude Desktop on 3P key (since version 1.37937.0) that controls whether users can add plugin marketplaces, has three limits. It does not limit Claude Code in a terminal. Claude Code managed settings usually win over it without `parentSettingsBehavior: merge`, so marketplaces should be restricted in those settings too. It also applies only while the app runs in third-party mode, which a user can leave by choosing Claude.ai at sign-in. The `deploymentMode` key is the way to prevent that.